To know which run and which phase an event refers to, a Claude Managed Agents (beta) client with dynamic workflows turned on for its agent reads two IDs: `workflow_run_id` and `workflow_run_phase_id`. The phase ID is `WorkflowRunPhaseID` in C# and Go, `workflowRunPhaseID` in PHP and `workflowRunPhaseId` in Java. Entry into a phase is reported with those two by `workflow_run.phase_started`. Departure adds a third, `phase_started_id` (C#, Go: `PhaseStartedID`; PHP: `phaseStartedID`; Java: `phaseStartedId`), on `workflow_run.phase_ended`.